Recent Claude usage and cost figures may be incomplete, because the beta Usage and Cost Analytics API usually receives data within 4 hours and sometimes needs as many as 24. Billed amounts should come from the invoice, as revisions can reach months that have already closed. When a report needs stable numbers, end its range no later than a point known to be complete: take a `data_refreshed_at` you have already seen and keep `ending_at` at or before it.